A platform engineer at a game studio wants a short list: the rules tied to one identity issuer, old retired ones included, and no more than twenty-five of them.

The `anthropic_federation_rules` data source in the Anthropic Terraform provider (public beta) accepts three optional arguments that cover this. `issuer_id`, a String, filters to rules referencing that federation issuer. `include_archived`, a Boolean, adds archived resources and defaults to false. `max_items`, a Number, sets the maximum number of items to fetch; when it is unset or 0, all items are fetched.

```hcl
variable "issuer_id" {
  type = string
}

data "anthropic_federation_rules" "studio" {
  issuer_id        = var.issuer_id
  include_archived = true
  max_items        = 25
}
```

Removing the `max_items` line, or setting it to 0, lifts the limit.